**Claude Desktop 1.15200.0 and gateway policy in 2.1.260**

Claude Desktop versions earlier than 1.15200.0 ignored one value that the Claude apps gateway sent after the Claude Code 2.1.260 release of September 3, 2026. The gateway had switched that value to a list form read only by 1.15200.0 and later, and its name was `orgPluginSettings`. The release also let the gateway handle newer Claude Desktop keys, among them `userPluginUploadsEnabled` and `userPluginMarketplacesEnabled`, which go in `desktop` policy blocks.